# Troubleshooting: why Amazon Bedrock rejects an `anthropic_beta_bedrock_agent`

The `anthropic_beta_bedrock_agent` resource in the Anthropic Terraform provider manages a Claude Managed Agents agent on Amazon Bedrock. When a request for such an agent is refused, check these causes.

| Argument | Mistake | Result |
|---|---|---|
| `execution_identity` | No role, or an empty one, in the create-agent request | 400 error |
| `model` | A Claude model name, `claude-sonnet-5-5` | 400 error |
| `model` | An ID lacking a geography prefix, `anthropic.claude-sonnet-5-5` | 400 error |
| `model` | An inference profile ARN | 400 error |
| `tools` | A `configs` entry naming `web_fetch` or `web_search` | 400 error |
| `multiagent` | Any type other than `coordinator` | 400 error |
| `mcp_servers` | A server that no `mcp_toolset` in `tools` references | Rejected |

**Role.** Supply the IAM role, in your account, that a session can take when its create-session request names none.

**Model.** Use an inference profile ID that carries its prefix.

**Tools.** Remove the two web tools, because Amazon Bedrock does not support them. The list can hold 256 tool configurations at most.

**Orchestration.** Switch to `coordinator`, the only multiagent type that Amazon Bedrock supports.

**MCP servers.** Reference every listed server from an `mcp_toolset`, or drop it. The list is capped at 20 servers, and no two may share a name.

These lines show accepted forms:

```terraform
execution_identity = {
  aws_role = { role_arn = "arn:aws:iam::111122223333:role/ExampleAgentRole" }
}
model      = { id = "us.anthropic.claude-sonnet-5-5" }
multiagent = { coordinator = { agents = [{ self = {} }] } }
tools      = [{ agent_toolset_20260401 = {} }]
```